**Q: First time touching CDK. What do I type, in order, to get the riv2025-long-horizon-coding-agent-demo infrastructure deployed?**

The infrastructure README of anthropics/riv2025-long-horizon-coding-agent-demo, an archived re:Invent 2025 demo, splits the work into prerequisites and deployment. Install the dependencies, configure your AWS credentials, and bootstrap the AWS CDK (Cloud Development Kit), which is needed only the first time:

```bash
npm install
aws configure
cdk bootstrap
```

After that, preview the changes with `cdk diff` and deploy to AWS with `cdk deploy`:

```bash
cdk diff
cdk deploy
```

If you want settings other than the defaults, pass them with the `-c` flag. The README's example sets a project name and the production environment:

```bash
cdk deploy -c projectName=my-agent -c environment=prod
```